**Q: I can open every MCP tunnel's details in the Claude Console with my developer role. Doesn't that mean I can archive the stale ones too?**

No. For MCP tunnels on Claude Platform (research preview), the developer role is view-only: you can see the **MCP tunnels** page and each tunnel's details, but you can't change them. Archiving belongs to the admin role in your organization, as do creating tunnels, rotating the tunnel token, and managing certificates.

You can still use your access to identify the stale tunnels and pass an admin their names and workspaces. Be exact, because once the admin selects **Archive**, that tunnel immediately stops accepting connections for the private MCP servers behind it, and the change is permanent.